The `/claim-chart` skill in Anthropic's claude-for-legal repository gives an example markdown table for each of its two modes. The patent-mode example has the columns number, Element (verbatim), Accused feature, Evidence (pin-cited), Mapping, State and Verified:

```markdown
| [#] | Element (verbatim) | Accused feature | Evidence (pin-cited) | Mapping | State | Verified |
```

The civil-mode example has number, Element, Evidence supporting (pin-cited), Evidence contradicting, Strength, State and Verified:

```markdown
| [#] | Element | Evidence supporting (pin-cited) | Evidence contradicting | Strength | State | Verified |
```